The head of a fast-growing sales department opens a position nearly every month. Each time she starts in Claude Cowork, she rounds up the same spec template and restates the same instructions about how her company writes role specs.

For someone who opens roles regularly, the better setup is a Cowork project. She creates it from the parent Hiring folder, the one that contains individual role folders such as `Hiring / Senior-PM-Growth`. With the project in place, her templates and instructions stay attached, so the next opening doesn't begin with gathering them again. A manager who hires only occasionally can simply drag the role spec template, leveling guide and team charter into one folder and point Cowork at it. The project is the step recommended for repeat use.